An agent who needs to scroll a customer's page in a Zoom Cobrowse SDK session can do so, though no type other than `'scroll_page'` is supported in `remoteAssistTypes`. With `enableCustomerConsent: true`, the customer has to approve. Confirmation when stopping is controlled by `requireStopConfirmation`, and `enable: true` switches the feature on. The zoom-cobrowse-sdk skill in the partner-built Zoom plugin of anthropics/knowledge-work-plugins names this feature remote assist and groups the options under `remoteAssist`.

```javascript
remoteAssist: {
  enable: true,
  enableCustomerConsent: true,
  remoteAssistTypes: ['scroll_page'],
  requireStopConfirmation: false
}
```